The `thinking` type `between_tools` works on exactly one model, Claude Sonnet 5.5, where it turns thinking off. It has no use elsewhere in the Claude API: any other model returns a 400 for `thinking: {type: "between_tools"}`. That includes Claude Sonnet 5.6 and Claude Opus 5.6, so the setting doesn't carry forward to the next Sonnet version. The error text is:

```
"thinking.type.between_tools" is not supported for this model.
```